**Q: OK, I'd like the MCP Inspector's saved secrets in Docker to be encrypted. How do I make the key, and can I keep it in the same volume so everything's together?**

Keep it out of the volume. The key that encrypts the MCP Inspector's `secrets.json` belongs in a file that only you can read, outside the volume, outside the volume's backups and outside any repository. Generate it like this:

```bash
mkdir -p ~/.config/mcp-inspector
(umask 077 && openssl rand -base64 32 > ~/.config/mcp-inspector/secret-key)
```

The `umask 077` makes the new file readable by its owner alone. Mount that file into the container and point `MCP_INSPECTOR_SECRET_KEY_FILE` at it, supplying the same key on every run. Encryption doesn't remove all exposure: even encrypted, secrets on disk carry moderate risk.